A delete budget, held per parent organization, applies to two Compliance API calls in addition to the shared limit:

```http
DELETE /v1/compliance/apps/projects/{project_id}
DELETE /v1/compliance/apps/chats/files/{claude_file_id}
```

The first counts when the project is in the new projects experience, and the second when the file belongs to such a project. A 429 from this budget carries a `retry-after` header of `1`. Treat that figure as a minimum wait, and back off exponentially if the 429 repeats.